A technology reporter drafting a piece on Spotify's internal coding agent sees a low version number attached to it and is about to describe the tool as young. An editor asks her to check what the number means.

The tool is Honk, which Spotify built to automate code changes. In his Office Hours conversation with Boris Cherny, Niklas Gustavsson, Spotify's Chief Architect and VP of Engineering, said Spotify had released what it calls V2 that day. He added: "But I think in reality it's V8 or something like that." The team had done many iterations on Honk and simply did not keep track of them. V2 is therefore Spotify's label for the release, while V8 is Gustavsson's rough estimate of the real count, and she should attribute it that way.